Every time a new brokerage signs up, the engineer at a real-estate listing-writer service expects to redo the account preparation for Anthropic's safeguards program, so she has started a recurring ticket for it. The ticket isn't needed. Preparing an organization to offer Enterprise Frontier Safeguards (EFS) to customers on Claude Platform happens once: the company accepts the terms, connects its bucket and creates the workspaces that carry customer traffic.

The work belongs to an Organization Admin, and every step takes place in the organization that carries the brokerages' traffic. She should replace the recurring ticket with a single ordered one, because some settings can't be undone and the sequence therefore matters. Anthropic must already have approved the company to offer EFS. A company running on Amazon Bedrock follows a separate procedure.